The `--api-key-stdin` flag of the `ant` CLI (the Claude Platform's command-line tool) takes the API key from standard input. This lets a key held in a secret manager go straight to `ant` through a pipe, without being placed in the environment as `ANTHROPIC_API_KEY`. In this example, `op read` prints the key and `ant` uses it to list models:

```sh
op read op://vault/anthropic/api-key | ant --api-key-stdin models list
```